A freight-rail booking tool takes a route object, an optional wagon count and a date that must be written year first. The developer keeps pasting sample calls into the system prompt for Claude Opus 5.6.

Samples have their own place in a Claude API tool definition: `input_examples`, an array of example input objects. It is worth considering when a tool has nested objects, optional parameters or format-sensitive inputs, and this tool has all three.

```json
{
  "name": "book_freight",
  "description": "Books a rail freight slot on a route for a given date.",
  "input_schema": {
    "type": "object",
    "properties": {
      "route": {
        "type": "object",
        "properties": {
          "from": { "type": "string" },
          "to": { "type": "string" }
        },
        "required": ["from", "to"]
      },
      "date": { "type": "string", "description": "YYYY-MM-DD" },
      "wagons": { "type": "integer" }
    },
    "required": ["route", "date"]
  },
  "input_examples": [
    { "route": { "from": "Hamburg", "to": "Basel" }, "date": "2031-04-09", "wagons": 3 },
    { "route": { "from": "Lyon", "to": "Turin" }, "date": "2031-11-20" }
  ]
}
```

Every example must be valid against the tool's `input_schema`, so both include the required `route` and `date`.